Ingrid asked Claude to convert her recipe site's date handling to a new format, and three messages later she decided the old way was better. She started opening files one at a time to reverse the edits by hand.

Checkpoints in the Claude Code VS Code extension undo Claude's file edits from the conversation itself. In the chat panel, Ingrid finds the message she sent before the unwanted edits, in this case her request about dates. She hovers over that message, clicks its curved arrow button, and selects **Rewind code to here**. Her files return to that earlier point.

Rewinding has limits. There are things it can't undo and things it can overwrite, so Ingrid shouldn't assume that it reverses everything or leaves all other changes intact.